**Does `screenshot` even have an input type in the computer toolset? Where do I import these from?**

Yes, it has one, `BetaComputerScreenshotInput`, although it carries no fields. In the beta computer toolset of the Claude Python and TypeScript SDKs, four tools take no input fields: `screenshot`, `cursor_position`, `left_mouse_down`, and `left_mouse_up`. Their input types live in the same place as those of every other computer tool. In Python:

```python
from anthropic.types.beta import (
    BetaComputerCursorPositionInput,
    BetaComputerScreenshotInput,
)
```

In TypeScript:

```typescript
import type {
  BetaComputerCursorPositionInput,
  BetaComputerScreenshotInput
} from "@anthropic-ai/sdk/resources/beta";
```

Use them to annotate the `input` parameter of the matching method on your `BetaAbstractComputerToolset20260801` subclass. That base class comes from a different module: `anthropic.tools.computer` in Python and `@anthropic-ai/sdk/helpers/beta/toolsets` in TypeScript.